A one-page brief is due to the CTO of a water utility, explaining what it takes to add safeguards to an internal pump-maintenance assistant: the terms, the prerequisites, and the stages.

Enterprise Frontier Safeguards (EFS) is in beta and is offered under the customer's agreement with Anthropic, such as the Internal use only terms, the Commercial Terms of Service, and the Service Specific Terms. On Claude Platform on AWS, setup needs three things: the Admin role in the Claude Console, EFS access for the organization, and IAM permissions for the IAM principal. The work happens in the Claude Console, opened from the AWS Console, in three stages:

1. Add cloud resources: storage buckets and encryption keys.
2. Turn on EFS for a workspace.
3. Check the setup.

Planning comes first, since some choices can't be undone.